**Q: Choosing where to host our Claude traffic, and faster output is a must. Which platforms offer it, and are there any quirks?**

Fast mode, which raises output tokens per second by up to 2.5x at premium pricing, is supported on four platforms: the Claude API, Microsoft Foundry, Claude Models on Google Cloud (Anthropic managed) and Claude Models on Google Cloud (Google managed). Availability depends on the model, so confirm your specific model and platform pairing.

Two platforms behave differently. Microsoft Foundry has dedicated model IDs ending in `-fast`; you send requests to a deployment of one of those and leave `speed` out. On Claude Models on Google Cloud (Google managed), Google Cloud is the one that manages rate limits and quotas.